**A limit on tasks started from Cowork**

How a task is started matters for one capability on Claude Team and Enterprise plans where **Chat** and **Cowork** are offered separately. If a member begins a task by choosing **Cowork**, computer use is unavailable in that task. Browser use is a different capability, and owners can still let Claude open websites in Cowork through the desktop app's built-in browser or Claude in Chrome.